**Single sign-on tokens and event streams**

A single sign-on token limits the life of the event streams that it opens on self-hosted Claude Managed Agents. Such a stream ends a minute after the token expires. This differs from streams opened with a leaked key or worker token, which can stay open until you restart the servers. The distinction matters when you revoke and replace credentials after stopping a sandbox by hand.